An engineer at a chess-coaching site is making onboarding flashcards about the services that power the site's AI coach. Two cards end with the same sentence, pasted from one to the other: "Not eligible, unless you host it yourself." One card is about zero data retention (ZDR) and the other is about HIPAA.

The coach runs on Claude Managed Agents (beta), and only one of its two data handling statuses has an exception. For ZDR, Managed Agents is not eligible, except for self-hosted Managed Agents under Legacy ZDR. Self-hosting alone is not the whole condition, so that card has to name Legacy ZDR as well. For HIPAA, the status is "Not eligible" with no exception, and it applies to all Managed Agents sub-features. The "unless" clause comes off the HIPAA card entirely.